Datapack-builder, a skill in Anthropic's Investment Banking plugin for building Excel data packs, uses a two-layer color scheme of mandatory font colors and optional fill colors. It sums up the scheme this way: "Font color tells you WHAT it is. Fill color tells you WHERE it is (if used)." When fills are in use, blue text on light green fill means user-entered data, black text on a white background means a calculated value, and green text on a white background means a reference from another tab.